Fine-grained tool streaming entered beta on the Claude API on June 11, 2025. With the feature on, Claude streamed tool use parameters without buffering and without JSON validation. At launch, it was enabled with this beta header value:

```
fine-grained-tool-streaming-2025-05-14
```

The header carries a May 14 date even though the feature launched in June.